**Q: Which Claude API endpoint do I call to make a new service account for my org?**

Send a `POST` request to `/v1/organizations/service_accounts`. The full URL is `https://api.anthropic.com/v1/organizations/service_accounts`, and the operation is called Create Service Account. It creates the service account inside the organization that the caller belongs to.

A service account is a named, non-human workload identity that workload identity federation rules target. The JSON body needs a `name` and can also carry `description` and `organization_role`. Authenticate with an OAuth access token that has the `org:admin` scope, because this endpoint does not accept Admin API keys. A successful call returns HTTP 200 with a `ServiceAccount` object describing the new account.